A cleanup job that archives old workspaces with an API key can get a 403 on some of them in a Claude Console organization. The Admin API counts `POST /v1/organizations/workspaces/{workspace_id}/archive` as a sensitive action, needing an `org:admin` access token by default, when the workspace has External Storage attached. Setting up that storage is also sensitive: creation with `POST /v1/organizations/external_storage`, changes with `POST /v1/organizations/external_storage/{external_storage_id}`, and activation with `POST /v1/organizations/external_storage/{external_storage_id}/activate`.